Before approving API spend, a lab manager asks a researcher how large the multi-agent proof run will be if nobody changes anything.

For `/math-proof:siege`, the multi-agent skill of the math-proof plugin for Claude Code, the defaults are:

```
ESC_ROUND = 4
WAVE = 4
WAVE_DEEP = 10
MAX_ROUNDS = 14
MIN_ROUNDS = 4
REFINE_STEPS = 2
MAX_COMMIT = 9
```

An unchanged run therefore has at most 14 rounds, with up to 4 queries (self-contained questions for workers) per round before the escalation round 4 and up to 10 per round from then on. MIN_ROUNDS is the round from which the judge may conclude freely, and REFINE_STEPS and MAX_COMMIT apply to the FULL proof tail after the rounds. The researcher can override any of the seven by name with NAME=value tokens before the problem, such as `MAX_ROUNDS=8 WAVE_DEEP=6`.